**Getting one aggregated row for a whole period**

Reports that cover a week or a month call for a single row per entity, combined across all the days. The Claude API's beta List User Activity endpoint, `GET /v1/organizations/analytics/users`, calls this rollup mode. It is switched on by giving the first day of the range, a YYYY-MM-DD UTC date that is itself included and that falls on or after 2026-01-01, in the `starting_date` parameter. Leave out the single-day `date` parameter when doing so, because the two are alternatives. Access takes a Claude Enterprise plan and the `read:analytics` scope.